**How to manage credit spending with the FullEnrich plugin for Claude**

FullEnrich's plugin lets Claude find business contacts and enrich them with work emails and phone numbers. Some of its actions are paid for in credits, and these steps follow the guidance in its Claude marketplace listing.

1. **Have an account.** The plugin requires a FullEnrich account.
2. **Know which actions are paid.** Enrichment, reverse email lookup and search exports consume credits. Previewing a search costs nothing.
3. **Check the balance.** Use the `get_credits` tool before a paid action. Its output is a balance. It is not a cost estimate, so it shows what you have and does not show what the next action will cost.
4. **Review the request yourself.** The plugin's Model Context Protocol (MCP) tools, the tools that the assistant calls, do not enforce a separate pre-spend confirmation gate. FullEnrich advises reviewing the scope and the requested fields with your assistant before execution.
5. **Run the enrichment or export.** The enrichment tools are `enrich_bulk`, `enrich_search_contact` and `get_enrichment_results`. The export tools are `export_contacts`, `export_companies` and `export_enrichment_results`.

Steps 3 and 4 address different questions. The balance check tells you how many credits remain, while the review covers what is being requested. Because the tools do not impose their own confirmation step before spending, the review has to take place in the conversation before the paid action is executed.

The six enrichment and export tools in step 5, together with `get_credits` and six search and list tools, make up the 13 tools that the plugin lists.